**Q: Same long prompt, every day, in the Claude Chrome side panel. How do I stop retyping it?**

Save the instructions as a skill. To reuse them in Claude in Chrome, type "/" in the side panel and run the skill from there.

You may come across advice about shortcuts, which are the older way of reusing a prompt. Shortcuts function only in the classic side panel on Team and Enterprise plans, and they no longer run on Pro and Max. When the side panel runs as a Claude Cowork session, a skill you save there can be run from any surface.